**The `/workspace` mount in a spawn script**

`/workspace` is the path in a self-hosted Claude Managed Agents (beta) sandbox where a spawn script, your per-session launcher, mounts a host directory. Because of the mount, the session's deliverables can be retrieved once the sandbox has exited. The downloaded `skills/` tree and any intermediate files end up there as well. The script first creates a directory for the session:

```bash
mkdir -p "/host/outputs/$ANTHROPIC_SESSION_ID"
```

It then adds `-v "/host/outputs/$ANTHROPIC_SESSION_ID":/workspace` to `docker run`. The `/host/outputs` location is your choice.